**My last name changed a while ago, and Claude for Government still has the old name and the old email. I was going to ask our organization's owner to retype it. Is that the right person?**

No, this one goes to the team that runs your agency's identity provider or directory. In Claude for Government, both your name and your email address come from the agency's directory, so that team is the one to ask when either is wrong. The Email field on the Account tab is the address you sign in with, and you can't change it there yourself, since the tab is read-only.

Your organization's owner is the right contact for the other three fields on the Account tab: Organization, Role, and Seat tier.